`tool_use` and `pause_turn` mean different things as Claude API stop reasons once server tools (tools that Anthropic runs, such as web search) are in a request. A `stop_reason` of `tool_use` reports that Claude called a client tool, one that the developer's code executes, possibly in parallel with a server tool that has not run yet. A `stop_reason` of `pause_turn` reports that the API paused its server-side agentic loop during a long-running turn. The first is answered with `tool_result` blocks, while the second is continued by passing the paused response back as-is.